**Q: With a scope-limiting prompt in place, does Claude Fable 5.1 just stay silent about slow queries or vague requirements it runs into?**

Anthropic's scope instruction asks for reporting, not silence. Pre-existing bugs, performance concerns and unmentioned behavior go into the summary as follow-ups, and Claude Fable 5.1 changes them only when the requested behavior cannot work otherwise. For an ambiguous task, it builds one reading, the one best supported by the wording and surrounding code, and states that assumption. The relevant sentences are:

```text
If, while working or testing, you find a pre-existing bug, a performance concern, or behavior the task doesn't mention, don't fix, optimize or extend it in this change unless the requested behavior cannot work without it; report it as a follow-up in your summary. Where the task is ambiguous, implement the reading its wording and the surrounding code most directly support, state that assumption in your summary, and don't build for the other readings as well.
```